**Questions and answers: acting on behalf of a Zoom user**

These answers follow the OAuth environment variables reference that ships with the Zoom plugin for Claude, found in the partner-built directory of Anthropic's knowledge-work-plugins GitHub repository.

*Which OAuth flow suits an app that acts for a Zoom user?*

The reference says to use the Authorization Code flow when acting on behalf of a Zoom user. Its advice for the other case, where user consent is not required, is to use S2S OAuth, short for Server-to-Server OAuth.

*What does user-level OAuth add to the `.env` file?*

It makes `ZOOM_REDIRECT_URI` required. That variable serves as the authorization code callback, and the reference points to the OAuth redirect/allow list in Zoom Marketplace as the place to find it.

*Does the authorization code itself belong among the standard `.env` keys?*

It does not. The reference classes `ZOOM_AUTH_CODE` as a runtime-only value, separate from its table of standard keys. The redirect URI is a configured setting, while the code is something generated at runtime.

*How are the tokens handled?*

`ZOOM_ACCESS_TOKEN` and `ZOOM_REFRESH_TOKEN` are on the same runtime-only list as `ZOOM_AUTH_CODE`. For all three, the plugin's guidance has two parts: generate them at runtime, and keep them in secure storage.

*What should a developer check before starting a user-level build?*

The developer confirms that the app acts on behalf of a Zoom user, which points to the Authorization Code flow. After that, `ZOOM_REDIRECT_URI` is set from the Marketplace redirect/allow list, and secure storage is arranged for the three runtime-only values.